A user who wants text translated on the spot, with their own glossary, style guide and preferred terminology applied, can ask for it inside an AI assistant. The translation goes through the MT API of Smartling, the cloud-based translation management platform. Instant translation of this kind is the first capability named in the Claude marketplace listing for the Smartling MCP server.